Enterprise Data Controls concerns the encryption key and the review of flagged cases on Anthropic-managed storage, where Anthropic keeps encrypted copies of a workspace's prompts and responses. With it, an organization on Claude Platform can use a customer-managed key, which is held in the organization's own key management service, or it can turn off Anthropic Human Review. It comes with the same terms as the Enterprise Frontier Safeguards (EFS) beta, though a workspace on Anthropic-managed storage isn't on EFS.